**`resultType` in MCP Events results**

`resultType` has the value `"complete"` in every result defined by the Events extension of the Model Context Protocol (MCP). SEP-3415 (created 2026-10-05), which specifies the extension for protocol revision `2026-07-28` and later, sets this as a convention that applies throughout. Each such result is a standard `Result`.

```
resultType: "complete"
```